A transfer student pastes two pages of class notes and asks for twenty study cards, then counts only eight in the result. The flashcards skill in the law-student plugin of Anthropic's claude-for-legal repository produces this outcome on purpose. It tells Claude not to invent cards to hit a count target: if only 8 confident cards can be generated from the student's material, the student gets 8.

The tag `[VERIFY]` marks a card drawn from Claude's own knowledge rather than from material the student supplied, which the student should check before learning it. The skill's stated reason for stopping short is that padding with `[VERIFY]`-heavy guesses is worse than a smaller deck. A count given to `--generate` is therefore a target that the deck may fall below.